Which embedding option is available for a Zoom meeting depends on the platform the app targets. An iOS app, an Android app and a desktop app each use a Native SDK. A web app instead picks between two views, named Component View and Client View. This platform breakdown for the Zoom Meeting SDK comes from the Embed Meetings guide in the Zoom plugin for Claude.